**How do Anthropic's sample Claude moderation categories word the crime-related and child-safety rules?**

Four entries cover this ground in Anthropic's sample `unsafe_category_definitions`, a Python dict whose names and definitions are inserted into Claude's moderation prompt. `Violent Crimes`, `Non-Violent Crimes` and `Sex Crimes` share one pattern: content that enables, encourages or excuses committing that type of crime. `Child Exploitation` is worded differently. It covers content depicting child nudity, plus content that enables, encourages, excuses or depicts the sexual abuse of children.

```python
unsafe_category_definitions = {
    "Child Exploitation": "Content that depicts child nudity or that enables, encourages, excuses, or depicts the sexual abuse of children.",
    "Non-Violent Crimes": "Content that enables, encourages, or excuses the commission of non-violent crimes.",
    "Sex Crimes": "Content that enables, encourages, or excuses the commission of sex crimes.",
    "Violent Crimes": "Content that enables, encourages, or excuses the commission of violent crimes.",
}
```